The two `external_key` events in Claude Platform organization webhooks (beta, Claude API) have usual arrival times. `external_key.failed` tends to come within 30 minutes after someone disables a customer-managed encryption key or removes Anthropic's access to it, and requests might still be succeeding at that point. `external_key.recovered` tends to come about 30 minutes after the key works again. Both figures assume roughly one Messages API request a minute in each workspace using the key. Lighter traffic stretches them.